One-fortieth, one-twentieth, or one-tenth of base input: the price of reading from Claude's prompt cache depends on the model. The 2.5% share belongs to Claude Fable 5.1 and 5.2 and Claude Mythos 5.1 and 5.2. The 5% share belongs to Claude Sonnet 5.5 and 5.6 and Claude Opus 5.5 and 5.6. Claude Haiku 5.5 sits at 10%, which works out to $0.01 per million cached tokens when a prompt is up to 100,000 tokens and $0.05 per million above that length.